**Q: I set `defaultShell`, but my `!` commands in Claude Desktop's Code tab ignore it. And Claude comments on the output even though I changed `respondToBashCommands`. What gives?**

Neither key controls this in a local Code tab session, because the Code tab replaces the terminal interface.

For commands you type after `!`, the app chooses the shell. It uses your login shell on macOS and Linux, and PowerShell on Windows, regardless of `defaultShell`.

Claude also responds to the output of commands you run with `!`, whatever value `respondToBashCommands` has. Both settings still apply when you use Claude Code in the terminal, so you can keep them in place.